**Worked example: Claude Code on Google Cloud's Agent Platform through a slow gateway**

A team already uses Claude Code with Google Cloud's Agent Platform and now routes requests through an LLM gateway. The gateway is slow to answer and sometimes pauses for more than 5 minutes between streamed chunks. They add four variables to `~/.claude/settings.json` (the project ID and URL are illustrative):

```json
{
  "env": {
    "ANTHROPIC_VERTEX_PROJECT_ID": "my-gcp-project",
    "ANTHROPIC_VERTEX_BASE_URL": "https://gateway.example.com",
    "API_TIMEOUT_MS": "1200000",
    "API_FORCE_IDLE_TIMEOUT": "0"
  }
}
```

The first pair handles routing. Requests are addressed to the GCP project in `ANTHROPIC_VERTEX_PROJECT_ID`, while `ANTHROPIC_VERTEX_BASE_URL` overrides the Agent Platform endpoint URL so that traffic reaches the gateway. The same override serves custom endpoints.

`API_TIMEOUT_MS` deals with the slow start. Each API request attempt gets this many milliseconds to receive its response headers, and 1200000 doubles the default of 600000 (10 minutes). Values can go as high as 2147483647. Once headers arrive, this variable places no limit on how long a streaming response runs, so it does nothing for the pauses.

Those pauses are the reason for `API_FORCE_IDLE_TIMEOUT`. Claude Code's body idle timeout aborts a streaming model response when 5 minutes pass without bytes, and `0` switches it off. The other value, `1`, would keep it on for every provider.

One risk remains. The stream watchdogs operate independently of the idle timeout, so a long silent pause can still be aborted with `0` in place.